On Monday morning, Aisha opens Claude Code, which her team runs through Google Cloud's Agent Platform, and her credential has expired over the weekend. On an older version she used to sit through a long run of retries before learning what was wrong.

Claude Code v2.1.228 and later cuts that wait short. For a Google Cloud credential that is expired or missing, it throws away the credentials it had cached, retries at most twice, and then shows the error so she can re-authenticate immediately. Before v2.1.228, a failing Google Cloud credential consumed the whole retry budget first.

The same short sequence applies to her colleague whose AWS credentials fail to load on his machine: cache discarded, up to two retries, then the report. Both cases belong to the "Could not load AWS or Google Cloud credentials" error.